**`authorization_server_issuer` on `mcp_server_managed_auth_updated`**

`authorization_server_issuer` holds the issuer identifier of the authorization server that an administrator has confirmed for an MCP server's enterprise managed authorization (auto-connect), as of after the change. It appears on the `mcp_server_managed_auth_updated` activity in the Claude Compliance API feed (`GET /v1/compliance/activities`). The value matters with Claude-issued auth (`managed_auth_mode` "claude"), where identity assertions for the server are issued only to this authorization server. It is null when none is confirmed. That is always so in other modes, and it happens with Claude-issued auth, for example, after the server's URL changes, until an administrator confirms one again.